The classification recipe at https://platform.claude.com/cookbook/capabilities-classification-guide contains more example code and detailed eval guidance, where "eval" is short for evaluation. It is relevant to building a classifier with Claude, and a support ticket router is one such classifier. The recipe also outlines in detail the approach of using a vector database and similarity search to retrieve the most relevant examples for a query, which helps when support requests are highly variable.